An online education company runs its student-facing tutor from one organization on Claude Platform on AWS, and its curriculum team uses a second, internal organization. The developer supporting the curriculum team wants Anthropic's safeguards program there and plans to file the request while signed in to the internal organization.

On Claude Platform on AWS, and equally on Claude Models on Google Cloud (Anthropic managed), the steps for Enterprise Frontier Safeguards (EFS, in beta) differ from that plan. A company that serves customers from a separate organization submits its application from that customer-serving organization, here the one behind the tutor. The application goes through the Verification Portal, Anthropic's site for applying to programs.

To use EFS in the internal organization, the developer contacts the company's Anthropic account team and doesn't open the Verification Portal from the internal organization.